**Writing our support runbook. What's the gate before we switch an end customer to zero data retention on our Claude-based product?**

The gate is the status of their data retention exemption. Before your platform gives zero data retention (ZDR) to an end customer who applied for it, check that the exemption is `active`. Having applied isn't the condition, and neither is having linked their user profile in Anthropic's Verification Portal, because linking doesn't approve anything by itself. ZDR has its own conditions and its own status field. Note in the runbook that end customers apply for ZDR from the enrollment link in the case where Anthropic told you that they do. If the exemption shows anything other than `active`, support should hold off on granting ZDR.